Analysts at a grocery chain paste SQL queries into a chat bot and expect one short reply. No second stage trims the output, so the developer told Claude Opus 4.8 to "mention only important problems." A join that double-counts sales went unreported.

"Important" is a qualitative term that leaves the bar for the model to judge, and Claude Opus 4.8 might withhold findings it places below that bar. For self-filtering in a single pass, where one call both finds and selects issues, the prompt should spell out a concrete reporting threshold:

```text
report any bugs that could cause incorrect behavior, a test failure, or a misleading result; only omit nits like pure style or naming preferences.
```

Under this wording a double-counting join qualifies as a misleading result, while a preference about alias names is the kind of nit that can be left out.